**Outcomes feel like session settings to me. Shouldn't my Managed Agents session config hold the goal and the grading criteria?**

They look like settings, but in Claude Managed Agents (beta) an outcome is an event. An outcome states what "done" means and supplies a rubric for a separate grader, and it always travels as a `user.define_outcome` event. Don't put `outcome`, `rubric` or `description` on `sessions.create()` as parameters.

The usual flow is to create a normal session, then send the event with `client.beta.sessions.events.send(...)` in the Python SDK. If you want one round trip, place a single `user.define_outcome` in the session's `initial_events` array. That is still the same event with the same rules: more than one such event in the array, or one missing its `rubric`, rejects the create with a 400.